The `timeout` request option takes a number of seconds and replaces the 10-minute limit that the Anthropic PHP SDK puts on non-streaming Claude API requests by default. On the client it becomes the default for all requests, and on a call it covers that request:

```php
use Anthropic\Messages\Model;
use Anthropic\RequestOptions;

$client = new Client(requestOptions: RequestOptions::with(timeout: 20));

$result = $client->messages->create(
    maxTokens: 1024,
    messages: [['role' => 'user', 'content' => 'Hello, Claude']],
    model: Model::CLAUDE_OPUS_5_6,
    requestOptions: RequestOptions::with(timeout: 60),
);
```

Here the client default is 20 seconds, and the `create` call is given 60.